**The `anthropic_beta_agent` Terraform resource**

`anthropic_beta_agent` is a resource in the Anthropic Terraform provider, which is installed from the source address `anthropics/anthropic` and is in public beta. Each instance manages one Claude Managed Agents `agent`. Two arguments are required: `model`, which identifies the model, and `name`, a human-readable name for the agent. Every other argument can be left out.

```terraform
resource "anthropic_beta_agent" "example_beta_agent" {
  model = {
    id = "claude-opus-5-5"
  }
  name = "My First Agent"
}
```